**Q: 400 error from `claude-fable-5-2` when I require a tool call. Bug?**

No, that response is expected. Claude Fable 5.2 rejects forced tool use, meaning a request that makes the model call a tool through the `tool_choice` setting. Two `tool_choice` types count as forced, `any` and `tool`, and a request to Claude Fable 5.2 carrying either one returns a 400 error.

Look through your request-building code for a `tool_choice` whose type is `any` or `tool`, and stop sending it to this model. If a shared helper adds one of those types to every call, that helper needs changing before it can be used with `claude-fable-5-2`.